A reconciliation test at a film post-production house keeps failing. It compares a cached copy of September 2026's Claude cost per project with a fresh pull, and an amount that sat under one film now sits under another, with a different `cost_code` value.

This can happen in the usage and cost analytics API, a beta feature with the header `analytics-usage-cost-2026-08-24`. A past month's split by project can be calculated again. Usage from before December 15, 2026 (UTC) that had no project when it occurred can then move in three ways: into a project for the first time, into another project, or into the rows with no project. Once moved, it takes the tag value that its new project had when the usage occurred.

Usage that was assigned to a project when it occurred doesn't move. The test should allow per-project figures for those earlier months to change.